Someone configuring a Claude Managed Agents agent in the Claude Console may want to give `web_search` an approximate location (`user_location`) or cap the text that `web_fetch` brings into context (`max_content_tokens`). The agent form is the place for allowing or blocking domains on the web tools, through its list controls, but these two settings are entered in another part of the Console. That part is the agent's **Raw** view.